Nonprofit staff who want to see Claude support a whole hire, beginning with an unfilled position and running through the new person's first 90 days, have a dedicated walkthrough on Claude Academy. The product it demonstrates is Claude Cowork. Its title is "Hire and onboard a new team member with Claude", and it belongs to Claude for Nonprofits in Action.